**Not running Helm directly here. How do GitOps or manifest-based installs of a Claude Enterprise MCP tunnel get stopped?**

Argo CD and `kubectl apply` (Kustomize included) follow the Helm removal instructions wherever the tool has none of its own. On Argo CD, turn off automated sync first. Then run the Helm stop commands without `helm uninstall` and the `&&` before it:

```bash
kubectl -n mcp-tunnel scale deployment/mcp-tunnel --replicas=0
kubectl -n mcp-tunnel wait --for=delete pod --timeout=330s \
  -l app.kubernetes.io/instance=mcp-tunnel,app.kubernetes.io/component=gateway
```

Finish only when the pods are gone. With Argo CD, delete this install's Application. With `kubectl apply`, delete from the cluster the resources in this install's manifests. Use the install's own cluster context, and substitute its name if it differs from `mcp-tunnel`.